**Whose credentials should resend the captures?**

An engineer receives Claude Opus 5.5 conversations recorded by a client's application and plans to replay them from a personal Claude API organization to look for preserved-thinking breaks (thinking blocks invalidated by history edits). The run would be wasted, since captures sent under a different organization get no diagnosis and teach nothing about the client's harness. The measurement calls for an API key from the same organization as the capture, preferably a dedicated key or workspace there.